Kenji builds support software in which one coordinating agent hands pieces of a ticket to smaller specialist agents. A colleague's design calls an agent as if it were a single tool, and a partner company runs its agent remotely. All three connect over the Model Context Protocol (MCP), and Kenji wonders whether MCP Tasks alone are enough for them.

The MCP Agents Interest Group is evaluating that question. Its Agents Extension Evaluation looks at agent-backed MCP use cases, and it explicitly includes three patterns: agent-as-tool, remote-agent, and supervisor/sub-agent. Kenji's design is supervisor/sub-agent, his colleague's is agent-as-tool, and the partner's is remote-agent. The goal of the evaluation is to determine whether an Agents Extension is needed to complement Tasks. The charter lists the evaluation as In Progress, so whether such an extension is needed remains an open question.